Say workspace A on Claude Platform is protected by one of your keys, and you now want requests covered by another key, or by no customer key at all. Editing workspace A won't get you there, since its key can't be changed or removed. The available path is a second workspace, B, set up with the other key or without one, followed by moving traffic from A to B. This is how Claude Platform handles a key change or an exit from customer-managed encryption keys (CMEK).